**Subject scope doesn't decide promptability**

The promptable classification on Claude Platform turns on what end customers (your own customers) can enter and receive. Covering just one field doesn't take an assistant out of it. A legal research assistant, for example, is still promptable if end customers can ask in their own words and get Claude's answers as written. A non-promptable offering is one that reliably limits the instructions, the output, or both, with the product enforcing the limit.